On a Linux desktop, a script or alias can start Claude Code in a local clone of `acme/payments` with "review open PRs" waiting in the prompt box. The script builds a `claude-cli://` deep link and gives it to the URL opener that most desktop environments include, `xdg-open`. Claude Code's handler has to be registered first, and without a desktop environment the command may have nothing to dispatch to.

```bash
xdg-open "claude-cli://open?repo=acme/payments&q=review%20open%20PRs"
```